The callback route in a moving-company inventory estimator is still an empty function. A test mover has just approved paying for Claude usage, the browser is back on the estimator's site, and nothing has been saved.

In Linked billing (Claude Platform OAuth beta), `auth.claude.com` redirects the browser to your redirect URI with a code, and the browser delivers that code to your back end. The route then has this work to do:

1. Check that `state` matches the stored value and that `iss` is `https://identity.anthropic.com/users`. Stop if either is missing or doesn't match.
2. Look for an `error` parameter, which means that no connection was made.
3. Send the code to `https://auth.claude.com/v1/oauth/token` at once, with the PKCE code verifier, the redirect URI and a client assertion. The code expires after 5 minutes.
4. Store the connection ID and the OAuth tokens. The exchange returns the tokens only once.